`transcripts[].object_key` doesn't guarantee a readable file. In a Safety Case, the investigation request of Enterprise Frontier Safeguards (beta), the key is `null` if Anthropic kept no copy of the message, and the Transcript object can also be absent from the bucket. `user_profile_id` may be omitted even when you sent a user profile. `item_id` is the `id` of the Messages API response. This Python loop over a parsed file, `case`, allows for the gaps:

```python
for entry in case["transcripts"]:
    message_id = entry["item_id"]
    profile = entry.get("user_profile_id")  # key can be left out
    key = entry.get("object_key")           # None if no copy was kept
```